A board-game publisher drafts full rulebooks with Claude and has just switched on a beta so that one long answer can be produced across multiple requests. The old handling code, copied from the standard samples, is still wired in. Does it still apply?

Only in part. The beta is Resumable Messages, which lets a single turn in the Claude Messages API span several requests. Once a request enables it, five values of `stop_reason` (the field explaining why generation stopped) are handled by the Resumable Messages steps, not the standard steps and samples:

- `max_tokens`
- `tool_use`
- `pause_turn`
- `refusal`
- `model_context_window_exceeded`

Such requests can also end with the beta value `server_timeout`. The rulebook text is then treated as truncated, and the turn is resumed if `stop_details.resumption` has the type `available`. Requests that leave the beta off keep the standard handling.